**Our repo sets `disableClaudeAiConnectors` to `true`. I put `false` in `.claude/settings.local.json`, which outranks the project file, so why didn't it flip?**

Normal precedence doesn't decide this key. In Claude Code, project local settings usually override shared project settings (`.claude/settings.json`), but a few security keys work differently: Claude Code honors the restrictive value from any settings file, whatever its level.

`disableClaudeAiConnectors` is one of those keys. A project-level `true` stays on even when another level sets it differently, so your local `false` has no effect. The same principle reaches the top of the stack: for a few security-sensitive keys, a stricter value from a lower level is honored over a value in the organization's managed settings.